**Model Selection Memo: A Research Agent That Receives Mid-Session Instructions in Claude Managed Agents**

Our research assistant on Claude Managed Agents has a primary agent that delegates to subagents. Partway through long sessions, analysts want to narrow the scope, ask for a more formal voice, or pass in figures fetched at runtime. The `system.message` event fits all three requests. It appends privileged system-level context whose effect starts with the accompanying turn and lasts through every later one, which suits a new persona, revised constraints or freshly fetched data. The event is gated by model, so the choice of primary model decides whether we can rely on it.

| Family | Primary models that accept `system.message` |
| --- | --- |
| Claude Fable | Fable 5, Fable 5.1, Fable 5.2 |
| Claude Mythos | Mythos 5, Mythos 5.1, Mythos 5.2 |
| Claude Opus | Opus 4.8 and later |
| Claude Sonnet | Sonnet 5.5 and later (Sonnet 5 is excluded) |
| Claude Haiku | Haiku 5.5 |

An early draft proposed Claude Sonnet 5 as the primary model. That option is out: with an unsupported primary model, the event comes back rejected with the validation error `model_does_not_support_mid_conversation_system`.

The subagents are a separate matter. A `system.message` is delivered to the primary thread and nowhere else, so the platform checks only the primary model and disregards what the subagents run on. A subagent on Claude Sonnet 5 therefore does not cause a rejection, and a subagent on Claude Opus 4.8 does not rescue a primary agent on Claude Sonnet 5.

**Recommendation:** pick the primary model from the table, choose subagent models on other grounds, and write each mid-session instruction for the primary thread, since that is its only recipient.